Three questions settle how a Claude Managed Agents client that real users rely on should run its custom tools. Can any call need approval, as happens under the `always_ask` or `auto` policy? Do calls outlast the SDK runner's time limit? Is the client in a language other than Python, TypeScript or Go? A yes to any of them points to writing your own loop, starting from the reference custom tool loop. When all three answers are no, the fit is the SDK's session tool runner.